Marta's engineering group runs all of its Claude work on a central server, and nothing executes on the staff laptops. While writing the configuration for Claude Desktop on third-party (3P), she wonders which values to give the two keys that control crash reports and product analytics.

Neither value matters in her case. In a deployment that runs every session on a server and none on the device, `disableEssentialTelemetry` and `disableNonessentialTelemetry` don't apply. The app sends Anthropic no crash, error, or performance reports and no product analytics.

One exception belongs in Marta's notes. Where the server sends Anthropic a usage report and accepts counts from the app, the app gives the server counts of its own starts and failures. The totals of those counts go into the server's report. The rule covers only deployments with no sessions on the device at all.